**What does a valid per-project report look like when I'm using the parent organization's key? I want one month, daily.**

That fits. With a parent organization's key, Claude Platform's usage and cost analytics API (beta) holds grouping by `claude_project_id` to the first row of the project grouping limits: a range of at most 31 days, `time_bucket_width` of `1d` or not set, and no other dimension such as `model`.

```
group_by[]=claude_project_id&time_bucket_width=1d
```

Setting `time_bucket_width` makes `ending_at` required. `cost_type` and `token_type` don't count as other dimensions. Using `1h` or `1m` buckets, adding `model`, or exceeding 31 days returns a `400` error. The same error comes back if any organization that the request reads lacks access to project tags.